**I'm new to quality work. Why does the Claude for Manufacturing NCR skill treat a defect so differently when it comes back after a corrective action was closed?**

According to the `ncr-writeup` skill in Anthropic's Claude for Manufacturing plugin, a recurrence after a closed CAPA (corrective and preventive action) is a materially more serious finding than a first occurrence. The skill gives three things that such a repeat can mean: the fix did not work, it was never really implemented, or it addressed a symptom. That finding changes what happens next and changes who needs to know. In an audit, the skill says, it is the difference between a minor observation and a systemic finding. For this reason the skill tells Claude to report, for any match, whether the earlier corrective action held.